A DevOps engineer using GitHub Actions needs a job that retests her team's coding agent on a schedule and whenever its instructions change. Anthropic's AI-native SDLC playbook gives an example, `.github/workflows/agent-evals.yml`:

```yaml
name: Agent evals
on:
  pull_request:
    paths: ['CLAUDE.md', '.claude/**']
  schedule:
    - cron: '0 2 * * *'
jobs:
  evals:
    runs-on: ubuntu-latest
    steps:
      - uses: actions/checkout@v4
      - run: npm install -g @anthropic-ai/claude-code
      - name: Run eval suite
        env:
          ANTHROPIC_API_KEY: ${{ secrets.ANTHROPIC_API_KEY }}
        run: |
          for eval in evals/*.json; do
            claude -p "$(jq -r '.prompt' $eval)" \
              --allowedTools "Read,Edit,Bash(make test)" \
              --output-format json > result.json
            ./evals/check.sh "$eval" result.json
          done
```

The workflow fires on pull requests touching `CLAUDE.md` or `.claude/**` and on cron `0 2 * * *`. It installs Claude Code through npm and reads `ANTHROPIC_API_KEY` from secrets. For each `evals/*.json` file, `jq` extracts the prompt, `claude -p` runs it with the tools `Read,Edit,Bash(make test)` and writes JSON output to `result.json`, and `./evals/check.sh` receives the eval file and that result.